**Q: I'm sketching a Windows app on the Zoom Video SDK with camera and mic controls, chat, screen sharing, a whiteboard and maybe recording. Which classes handle those features?**

Each feature maps to a helper class in the Zoom Video SDK for Windows. The partner-built Zoom plugin's reference (anthropics/knowledge-work-plugins) describes these:

| Feature | Class |
|---|---|
| Audio controls | `IZoomVideoSDKAudioHelper` |
| Video/camera controls | `IZoomVideoSDKVideoHelper` |
| Screen sharing | `IZoomVideoSDKShareHelper` |
| Chat messaging | `IZoomVideoSDKChatHelper` |
| Cloud recording | `IZoomVideoSDKRecordingHelper` |
| Phone dial-out | `IZoomVideoSDKPhoneHelper` |
| Command channel | `IZoomVideoSDKCmdChannel` |
| Whiteboard | `IZoomVideoSDKWhiteboardHelper` |
| Annotations | `IZoomVideoSDKAnnotationHelper` |

Note that the recording helper is for cloud recording. The command channel is listed with the helpers although its class name has no `Helper` suffix.